`OfBetaManagedAgentsAgents`, with a plural ending, is what releases 2.16.0 and earlier of the Anthropic Go SDK call the field of `anthropic.BetaSessionNewParamsAgentUnion` that selects a specific agent version for a Claude Managed Agents session. Later releases name that field `OfBetaManagedAgentsAgent`, in the singular. The snippet uses the newer spelling, and `version` holds the wanted agent version:

```go
Agent: anthropic.BetaSessionNewParamsAgentUnion{
    OfBetaManagedAgentsAgent: &anthropic.BetaManagedAgentsAgentParams{
        ID:      agent.ID,
        Version: anthropic.Int(version),
    },
},
```